**Four jobs, four agent types**

Evaluating an investment with external APIs, stored data and calculations run in code is work for a finance agent. Booking travel, keeping a calendar, scheduling appointments and preparing briefs falls to a personal assistant agent. An ambiguous customer service ticket suits a customer support agent, which escalates to a human when needed. A detailed report drawn from searching file systems, synthesizing sources and cross-referencing data across files comes from a deep research agent. Anthropic offered these four on September 29, 2025 as examples of what developers can build with the Claude Agent SDK.